**Q: What does hookify do?**

hookify is an official Claude Code plugin for automation rules, and its key feature is creating hooks from conversation patterns. Hooks are automatic actions in Claude Code; the README of the claude-code-setup plugin gives auto-format, auto-lint and blocking sensitive files as examples. The claude-automation-recommender skill, which lives in that claude-code-setup plugin in anthropics/claude-plugins-official, lists hookify under Git & Workflow. Its quick reference pairs the signal "Want automation rules" with hookify, so the skill recommends this plugin when a user wants such rules. It installs with `/plugin install hookify`.